The narrative part of Helen's bid is finished, but the money page is blank. She manages accounts at a commercial cleaning company. Her client has asked for a choice between service levels, payment tied to stages of the work, and a clear statement of what the figures take for granted.

The `pricing-and-proposal-options` component handles that page. It is part of Automations.app's Proposal & eSign Proposals plugin in the Claude marketplace, and its listing says it builds quote tables, commercial options, milestone invoices and assumptions for proposals. Each of Helen's needs has a match. The quote table lays out the prices, the commercial options give the client its choice, the milestone invoices follow the stages of work, and the assumptions state what the proposal takes as given.